**Why a Notification hook is quiet while you type, or early behind a dialog**

In a Claude Code terminal session, some `Notification` hooks don't run while you seem to be present, because they follow the schedule of desktop notifications. An alert may also arrive for a permission request or elicitation that you can't see yet: the six-second clock starts when the request comes in, even if a different dialog is covering it. The types tied to this desktop timing are `permission_prompt`, `idle_prompt`, `elicitation_dialog`, and `elicitation_url_dialog`.